A security analyst at a university has been told to assess a coming change to Claude before it reaches staff. He has an hour free and wants to know whether a recorded session from Anthropic will address his work or only general administration.

The on-demand webinar "Unified Claude: Security and admins Q&A session" lists four topics, and one is directly his: how to run a security review for the unified Claude experience. The other three are how unified Claude simplifies the governance experience for admins, why unified Claude makes it easier for end users to use Claude for work, and the rollout timeline together with what organizations can do now to prepare. One of the featured speakers is Abel Ribbink, Applied AI, Security at Anthropic. Unified Claude is what organizations are to migrate to before the separate chat and Cowork experience is deprecated.